Reaching a server and deciding which of its tools to use are separate jobs in the Claude Messages API's beta MCP (Model Context Protocol) connector, and each job has its own place in the request. How to connect is written in `mcp_servers`:

```json
{
  "type": "url",
  "url": "https://example-server.modelcontextprotocol.io/sse",
  "name": "example-mcp"
}
```

Which tools are on, and how each is configured, is written in the `tools` array, in an object that repeats the server's name in the required string field `mcp_server_name`:

```json
{"type": "mcp_toolset", "mcp_server_name": "example-mcp"}
```

That second object is the MCPToolset.